**Reference: the 18 tools of the Product Hunt plugin, grouped by name**

The Claude marketplace listing for the Product Hunt plugin names 18 tools, the individual functions that the plugin provides. The listing gives them in alphabetical order, from `find_alternatives` to `update_launch`. Sorting them by what their names suggest produces three groups that are easier to compare.

**Search and discovery (four tools).** Two names begin with "find": `find_alternatives` and `find_investable_startups`. Two contain "search": `search_launches` and `semantic_product_search`.

**Working on launches (six tools).** Three names pair a verb directly with "launch": `start_launch`, `submit_launch` and `update_launch`. Two refer to something attached to a launch, an editor in `open_launch_editor` and an asset in `prepare_launch_asset`. The sixth is `list_my_launches`.

**The rest (eight tools).** Seven names share the prefix "get": `get_categories`, `get_launch`, `get_launch_context`, `get_leaderboard`, `get_my_account`, `get_product_profile` and `get_products`. The remaining one is `submit_feedback`.

Four, six and eight add up to the full 18. A few names in different groups look alike and are worth keeping apart. Launches appear in both `search_launches`, a discovery tool, and `list_my_launches`, a launch tool whose name includes "my". The prefix "submit" is used twice, in `submit_launch` and `submit_feedback`. Likewise, `get_products` and `get_product_profile` are two separate tools, as are `get_launch` and `get_launch_context`.